Take the fields of a `Resource` in version 2026-07-28 of the Model Context Protocol (MCP) schema and add `type: "resource_link"`: the result is a `ResourceLink`, which a prompt or tool call result uses to point at a readable resource. Besides `type`, only `name` and `uri` must be set. The example adds two optional fields, `description` and `mimeType`; `icons`, `title`, `annotations`, `size` and `_meta` are also available.

```json
{
  "type": "resource_link",
  "uri": "file:///project/src/main.rs",
  "name": "main.rs",
  "description": "Primary application entry point",
  "mimeType": "text/x-rust"
}
```